The head of strategy at a listed company must tell the board how rivals compare on speed of expansion and, separately, on the cash they produce. The comps-analysis skill in the market-researcher plugin of Anthropic's financial-services GitHub repository gives Claude a decision framework that selects metrics by the question being answered, and it covers both cases.

"Which company is growing fastest?" calls for Revenue Growth %, EBITDA CAGR (the compound annual growth rate of earnings before interest, tax, depreciation and amortization) and User/Customer Growth. Margin metrics and leverage ratios are skipped.

"Which is the best cash generator?" calls for FCF (free cash flow, which the skill defines as Operating CF - CapEx), FCF Margin (FCF/Revenue), FCF Conversion and CapEx intensity. EBITDA and P/E ratios are skipped.

Under this framework, an EBITDA-based measure appears in the growth comparison for the board but stays out of the cash comparison.